A session that you deleted from the list in Claude Code agent view can get its row back. Agent view, in research preview, has a picker of earlier sessions for the repository you launched `claude agents` from, with the most recent at the top. Anything currently shown as a row is omitted from it. Selecting an entry and pressing `Enter` restarts that conversation as a background session. To reach the picker, type a bare `/resume`, or its alias `/continue`, in the input at the bottom of the screen, with no id or search term after it.